**Updates and troubleshooting for a running self-hosted Agent Proxy**

Updating and troubleshooting the self-hosted Agent Proxy for Claude Code (public beta) covers new versions, the Agent Proxy key, the serving certificate authority (CA), rollbacks, health checks, and error messages. The proxy is the service that an organization's self-hosted runners send session traffic through. Its key is issued at **Organization settings > Cloud environments** by someone with permission to manage the whole organization. Maintenance that takes the proxy down needs care, because an outage can interrupt running sessions.